**We'd like one helper that builds the opening events for both our scheduled deployments and our on-demand sessions in Claude Managed Agents. Same field name, so same rules, right?**

The name matches, but the accepted types don't. In Claude Managed Agents (beta), both a scheduled deployment and a session create request have an `initial_events` field. `system.message` is accepted in the scheduled deployment's list and is not accepted in the session's.

For session creation, the list may hold only `user.message` and `user.define_outcome` events. Your shared helper therefore needs to leave `system.message` out when it builds a session request. The server won't drop that event for you: validation of a session's `initial_events` is all-or-nothing, so one unaccepted event rejects the entire request and no session gets created.